A market-research agent uses server tools and sets `output_config.format` so that its results fit a dashboard. After a refusal, the developer tries the retry both ways: once with the partial answer appended as an assistant message, and once with the original body alone. The Claude API rejects both.

This is a known limit of fallback credit, the beta (`fallback-credit-2026-07-01`) whose refusal token credits a retry for earlier cache reads. The token can't be redeemed when server tools ran and the request also set an output format or forced a tool. The right move is to discard the token.

Retrying without it has a price, because the server tools run again and are billed again. The agent should show that cost, or the error itself, to its caller.